**Page order of the `daily-production-report` morning report**

The morning report page built by `daily-production-report`, a skill in Claude for Manufacturing, leads with what the meeting acts on and keeps all the evidence below it. It has six parts, in this order:

1. Safety blocks
2. Freshness banner
3. Headline figures
4. Today's actions
5. Floor view
6. The detail

The last part holds the report's tables, which may be collapsed but are never removed.